Lukas works on a large C++ codebase whose full build takes about fifteen minutes. In Claude Code, builds keep hitting a time limit, sometimes at two minutes and sometimes at ten.

Both numbers belong to the Bash tool's foreground timeout. Every foreground command runs under one, and Claude passes the `timeout` parameter with a call when it wants longer than the default. Two environment variables, set in milliseconds, control the limits. `BASH_DEFAULT_TIMEOUT_MS` applies when Claude passes no timeout and defaults to two minutes. `BASH_MAX_TIMEOUT_MS` caps what Claude can request and defaults to ten minutes.

To let Claude request up to twenty minutes, Lukas sets:

```
BASH_MAX_TIMEOUT_MS=1200000
```

If `BASH_DEFAULT_TIMEOUT_MS` is the larger of the two, its value serves as the ceiling.